**A few people on my team have both a personal and a work account in Claude Duet for Mac. Can I limit the app to a single account, and what happens to the extra ones?**

Set `disableMultiAccount` to `true` in a configuration profile for the preference domain `com.anthropic.aibo.macOS`, which is the profile admins deploy for Claude Duet for Mac. The app then allows one account at a time. The setting also affects accounts that are already there: it removes the others from the Mac, so it's worth telling your team before you roll it out. The value counts only when the profile enforces it, and sign-in limits apply the next time the app opens.